For the type checks in `shared/type-tests.ts` to apply to an ecosystem test project of the Anthropic SDK for TypeScript, the project's tsconfig `include` must list its `shared` directory; the SDK call cases come in through an import from `./shared/cases`. During a run those paths exist because the runner places a copy in the project's temp copy. Working in place is different: git ignores that directory within projects, so the developer supplies it by copying or symlinking the suite's `shared/` directory.